**Q: I've set up a few Claude integrations before and like to see the tool names first. What does Tana expose for pulling in context and handling items and documents?**

Tana's listing in the Claude marketplace includes ten tools in that area. Grouped by what their names suggest, they are:

- Retrieving context and looking things up: `contextRetrieval`, `getItemInfo`, `listEdges`
- Working with items: `createItems`, `deleteItems`, `pinItem`
- Documents, tables and artifacts: `moveDocuments`, `manipulateTable`, `createArtifact`, `generateImageDocuments`

The set covers changes as well as reading, since it has tools named for creating, deleting and moving. That fits the listing's statement that a user can write new items back to their team's Tana knowledge graph without leaving Claude.